**Design note: declarations and layout for an MCP App that embeds our editor in Claude**

*Goal.* Our MCP App, served by a remote MCP server, will show our web editor in an `<iframe>` inside its view, which is one rendered instance of the app's UI in Claude.

*Declarations.* Two kinds of loading need separate declarations. The editor's origin goes in `frameDomains`, because it is an embedded site. Requests that the view makes and assets that the view loads for itself are declared in the other `_meta.ui.csp` fields.

*Space.* An editor needs more room than the conversation gives it. Showing the MCP App in Claude's side panel or full screen provides that extra room. We won't use `Element.requestFullscreen()` for this, since apps should plan for that call to fail both in views and in embedded sites.

*Conditions for loading.* Before release we verify the three points that lie behind a Content Security Policy error naming `frame-src`: the origin entry is written in an accepted form, the `_meta` object sits on the content item, and Claude permits origins for the kind of connector we ship. For a directory connector, one listed in the Connectors Directory, the last point requires a Verified listing that allows each origin, and a newly declared origin can't load until the listing allows it too.

*Verification.* During testing we search the developer console for a line that opens with `[mcp-ext-apps-host]` and mentions `frameDomains`, which is where Claude states how it handled our declared origins. A test run without that line does not count as evidence that the origin was allowed.